While scripting keyless access for a language-tutoring app, a developer drafts a request that names the identity provider, the match conditions and the identity to act as. The draft says nothing about which workspace the access applies to.

That draft is incomplete. In Claude Platform's Workload Identity Federation (WIF), a federation rule binds an issuer (a registered OIDC identity provider) to a service account (a non-human identity). An Admin API request to create a rule requires one of two fields. Passing `workspace_id`, for example `wrkspc_01JwQvzr7rXLA5AGx3HKfFUJ`, enables the rule in that workspace at creation. The alternative is `applies_to_all_workspaces: true`. If the tutoring app lives in one workspace today, the developer passes `workspace_id`, and can add more workspaces later through the `/v1/organizations/federation_rules/{rule_id}/workspaces` subresource. The request authenticates with an OAuth bearer token that carries the `org:admin` scope.